**Revisiting governance posture in Claude Enterprise**

A governance review is something Claude Enterprise administrators should return to as usage grows. Anthropic recommends reviewing three things: data retention policies, audit log cadences, and project visibility defaults. Administrators should also configure usage guardrails, which manage consumption as the user base expands. These steps belong to Feature Rollout & Governance in Phase 4 (Scaling Adoption), which takes place after the initial deployment.